**I'm new to this. If I add the Workable plugin to Claude, can the assistant only look at applicants, or can it change things about them too?**

It has tools for changing things too. The Workable MCP server, which is the connection between an AI assistant and Workable, includes tools for creating candidates and acting on them. Its Claude marketplace listing shows two for creation, `create_candidate` and `create_talent_pool_candidate`. For acting on a candidate there are `move_candidate` and `disqualify_candidate`, and for leaving feedback there are `add_comment` and `add_review`. These line up with the listing's statement that users can move candidates through pipeline stages and add reviews and comments.